Does your service authenticate twice, first to a gateway with a token and then to the Claude API with an API key? If it does so by giving one Anthropic SDK client both credentials, upgrading the package alone will not be enough. That pattern worked in C# v12, Go v1 and Java v2, which placed key and token in separate headers. The releases that use API version `2026-10-21` (C# v13, Go v2, Java v3) reject a second credential, so the code must supply `X-Api-Key` as a manual header, and the gateway must strip `Authorization` from what it passes on.